Picture the last retry of a request failing while one job has completed unreported and another is halfway through. Anthropic's example Python loop for async tools on the Claude Messages API writes the completed job's final result into `messages`, halts the unfinished job, and records a `failed` result for it. Had the error struck while the loop was delaying its answer to Claude's `wait` call, no reply would be owed, because a response with any unanswered call hasn't been stored yet. All of this exit handling sits in the loop's `finally` block.